`user_message` is the resource behind the core message scopes in Zoom Team Chat. `team_chat:write:user_message` covers sending a chat message, `team_chat:update:user_message` covers updating one and `team_chat:delete:user_message` covers deleting one. `team_chat:read:user_message` serves two endpoints, Get a message and Get a forwarded message. Listing a user's chat messages has its own scope, `team_chat:read:list_user_messages`. Each of these granular OAuth scopes has an `:admin` variant in `granular-scopes.md`, from the Zoom plugin in Anthropic's `knowledge-work-plugins` repository.